**Three race condition fixes in the Claude Cookbook memory tool tutorial**

The Claude Cookbook memory tool tutorial (May 22, 2025) includes a review in which Claude Sonnet 4.6 (`claude-sonnet-4-6`) proposes three fixes for a race condition in a multi-threaded Python web scraper. A race condition here means threads modifying shared lists without synchronization. Option 1 guards the lists with a thread lock (`threading.Lock()`). Option 2 swaps them for thread-safe collections (`Queue`). Option 3 collects results from futures in the main thread. Claude labels Option 3 the best approach and builds its complete corrected scraper on it, calling it the cleanest.